A cartographer's mapping program responds differently to the mouse wheel when a modifier key is pressed, and she asks her developer whether an automated session can express "turn the wheel while holding Ctrl" as one step. It can. In the Claude Messages API, the `scroll` action of the computer toolset takes a `ComputerScrollInput`, and that input has an optional `text` field, a string or null. Despite its name, the field is not text to be typed. It is a key combination to hold down during the scroll action. The documented examples are `"ctrl"`, `"shift"` and `"ctrl+shift"`.

```json
{
  "scroll_amount": 2,
  "scroll_direction": "up",
  "text": "ctrl"
}
```

This input describes two clicks of the scroll wheel upward with Ctrl held. Because `coordinate` is omitted, the scroll happens at the current cursor position.